**Calls to missing tools and to unusable MCP servers**

A call to a tool that the session doesn't have fails without a trace in the events. In Claude Managed Agents with async tools (beta), it doesn't run, it has no event, and the agent gets an error, whether the agent or a script made the call. A tool that you removed is an example. A call to a tool of an MCP server that the API couldn't use also fails, with one difference: it can have events.